Dmitri, who builds internal tools for a logistics firm, ran an automated review on a pull request still marked as a draft and got no review back. He wonders whether something is broken.

Nothing is broken. The `/code-review` command in Anthropic's Code Review Plugin begins by checking whether a review is needed, and it automatically skips four kinds of pull request: closed ones, drafts, trivial ones (including trivial automated PRs), and those already reviewed. Dmitri's draft falls in the second group.

A second kind of silence is also by design. The plugin scores each issue from 0 to 100 for confidence and keeps only those at 80 or above. When no such high-confidence issue is found, the command skips the output. An empty result therefore means either that the pull request was skipped or that nothing reached the threshold.